The key `type` occurs twice in a Claude Managed Agents webhook body, at two nesting levels. At the outer level it reads `"event"`, which describes the envelope. One level down, `data.type` names what happened, with values like `"session.status_idled"`. Dispatch logic belongs on the inner field. In Python, with `event` as the object returned by the Anthropic SDK's `client.beta.webhooks.unwrap()` and `notify_user` and `alert_oncall` as the application's own functions:

```python
data = event.data
match data.type:
    case "session.status_idled":
        session = client.beta.sessions.retrieve(data.session_id)
        notify_user(session)
    case "vault_credential.refresh_failed":
        alert_oncall(data.vault_credential_id)
```